A distributor has missed three payments, and the in-house counsel at a furniture manufacturer has finished gathering the facts. She now needs a letter that can go out, plus a list of what to do afterward.

The demand-draft skill in the litigation-legal plugin of Anthropic's GitHub repository anthropics/claude-for-legal covers this step. Run as `/demand-draft`, it drafts a demand letter from a completed intake. It is meant for when a user says "draft the demand" or "write the [type] letter", or has a finished demand intake ready to become a sendable draft. Drafting is gated on a checklist of privilege, waiver, admission and FRE 408, the federal settlement-communication rule. She receives a .docx draft, a post-send checklist and an offer to create a matter. The plugin treats every output as a draft for attorney review.